Adaeze keeps her Claude Code plugin, `deploy-helper`, in a single repository and doesn't want a second one just to hold a catalog. She wants people to install straight from the repository she already has.

A plugin can be published from its own repository. She saves `marketplace.json` next to `plugin.json` inside `.claude-plugin/` and gives it one entry. That entry's `source` is `"./"`, meaning the repository root, and its `name` should be the same as the `name` in `plugin.json`:

```json
{
  "name": "your-marketplace",
  "owner": { "name": "Your Name" },
  "plugins": [
    { "name": "deploy-helper", "source": "./" }
  ]
}
```

The top-level `name` identifies the marketplace, the catalog Claude Code users add, while the entry inside `plugins` identifies the plugin itself. She swaps in her own marketplace name and owner.